A wholesale bakery supplier would like two thousand order records pulled every night so Claude can work with them in the morning. Routing that through Zapier, which bills per task, would produce a bill out of all proportion to the job.

The Zapier reference in the build-connector skill of Anthropic's Small Business plugin uses this very case, a nightly pull of two thousand records, as its example of volume that makes per-task billing absurd. Claude's instruction is to stop and say so plainly rather than present a bad Zapier bill as the only option. The reference also closes off a tempting detour: high volume is still not a reason to hand-build against the app's raw API. A scheduled export, covered in the skill's `discovery.md`, section 4, is usually the right answer at that volume.